**`client.organization().plugin_marketplaces()`: retrieve, update and list in the Anthropic Rust SDK**

`client.organization().plugin_marketplaces()` is the Anthropic Rust SDK resource for an organization's plugin marketplaces. Its `retrieve` and `update` methods use the same path with different verbs and both return `PluginMarketplace` when awaited, and `list` returns a page of marketplaces. The resource has no create method and no delete method.

| Method | Endpoint | Returns |
| --- | --- | --- |
| `retrieve(PluginMarketplaceRetrieveParams)` | `GET /v1/organizations/plugin_marketplaces/{marketplace_id}` | `PluginMarketplace` |
| `update(PluginMarketplaceUpdateParams)` | `POST /v1/organizations/plugin_marketplaces/{marketplace_id}` | `PluginMarketplace` |
| `list(PluginMarketplaceListParams)` | `GET /v1/organizations/plugin_marketplaces` | `Page<PluginMarketplace>` |